**Stamping an agent's name and deployment details on its telemetry**

To have all spans, metrics and events from a Claude Agent SDK agent carry its name, version and environment, supply those values as OpenTelemetry resource attributes through environment variables. TypeScript's `options.env` replaces the inherited environment, so `...process.env` goes first. The name belongs in `OTEL_SERVICE_NAME`, and the comma-separated deployment metadata belongs in `OTEL_RESOURCE_ATTRIBUTES`:

```typescript
const options = {
  env: {
    ...process.env,
    // ... exporter configuration ...
    OTEL_SERVICE_NAME: "support-triage-agent",
    OTEL_RESOURCE_ATTRIBUTES:
      "service.version=1.4.0,deployment.environment=production",
  },
};
```